**`description` and `timeout_ms` in the `Monitor` tool (Python Agent SDK)**

`description` and `timeout_ms` are inputs of `Monitor`, the Claude Agent SDK tool that watches a background source and sends its events to Claude. In the Python SDK, `description` is a short string shown in notifications. `timeout_ms` is optional and sets the deadline in milliseconds. Its default is 300000 and the largest accepted value is 3600000, yet the effective deadline never exceeds 1800000.

```python
{
    "command": "./watch_tests.sh",
    "description": "Watch test results",
    "timeout_ms": 600000,
}
```